**`kernel.yama.ptrace_scope` on Claude Code runner hosts**

`kernel.yama.ptrace_scope` should be 1 or more on the hosts of self-hosted Claude Code runners that sit behind the self-hosted Agent Proxy (public beta). At that value, a session can't trace the runner. Set it on the VM or on the Kubernetes node, in the image or the startup configuration. If the file `/proc/sys/kernel/yama/ptrace_scope` doesn't exist on the host, use a kernel that enables Yama.